**Lockout prevention for the IP allowlist**

The IP allowlist, a beta setting that for Claude Managed Agents works only on the first-party Claude API, is organization-wide. An address omitted from it loses access to the covered endpoints and to the Claude Console. Two steps avoid a lockout. First, collect the public IPv4 and IPv6 addresses or ranges that traffic leaves from, for every network the organization uses; home and mobile addresses can change without notice. Second, have an organization admin add all of them before saving.